**Why a Claude Code request failed instead of switching models on Amazon Bedrock**

A failed request after a model became unavailable often traces back to an explicit model choice. Running on a pinned model or an application inference profile ARN leads to failure. So does staying on the exact Sonnet or Opus version chosen at launch (with `--model`, for instance), or having most recently used `/model` in that session to select a specific non-default Sonnet or Opus version like Opus 4.8. Failure also occurs when every model Claude Code tries is unavailable. The list isn't exhaustive, and it describes sessions where no fallback model chain is configured.